Before recommending anything to her students, a coding bootcamp instructor named Hana likes to know what it is built on. A student has asked how Claude could possibly operate a real browser and see what developers see in their inspection panels, and she wants to give an accurate answer.

The marketplace listing for Chrome DevTools MCP names two underlying technologies. According to the listing, the plugin gives Claude full DevTools capabilities through Puppeteer and the Chrome DevTools Protocol. DevTools here covers the work that the plugin's 29 tools do: browser automation, performance profiling, network analysis and debugging. Hana can tell her student that, by the listing's account, Claude controls and inspects a live Chrome browser by way of those two technologies.